**Uploaded a new plugin version, but the listed components look old**

After a new upload, a Claude Enterprise plugin may still list the components, scan result, and version label of an earlier build. That happens when the newer version is not the one members receive, since the Plugins API fills `components`, `content_scan`, `manifest_version`, `reach`, `display_name`, and `description` from the served version. The benefit is that a single list call reflects what members get. Two IDs prefixed `pluginver_` reveal the gap: the newest version is `latest_version_id`, and the served one is `served_version_id`.